**Claude Enterprise usage has stopped: whom to ask**

A team member who finds that Claude has stopped working because the Enterprise organization ran out of credits or reached a spend limit needs someone with billing authority to resume it. Three kinds of people hold that authority: the Primary Owner, an Owner, or a person in a custom role with the Billing permission set to "Can manage". They take the steps that bring usage back, such as lifting the spend limit or, on self-serve plans, purchasing additional credits.